**Q: Notion already has its own agent. Why bother adding Claude through Managed Agents?**

A: Notion product manager Eric Liu gave Anthropic a few reasons. Users were asking for Claude, and they wanted it directly in Notion. In his words, customers "don't want to use one agent to talk to another agent to do a backflip to get things connected." Integration was also simple: Liu called Claude Managed Agents a great solution because Notion just pulled in the API and it worked within the product. Finally, he sees the two agents as having different strengths. Notion's own agent is good at using Notion but is not the best at coding, and Liu said Claude models are very good at that.